# Three edits to one Claude Tag channel resource, and what each does

Anthropic's Terraform provider manages Claude's settings in Slack through the Claude Tag API, a beta available only to Claude Enterprise organizations. One `anthropic_beta_claude_tag_slack_channel` resource declares the settings of one channel. The three edits below look small in a diff, but their effects are far apart.

**Edit 1: change `enabled`.** Setting `enabled = false` inside `settings` and keeping the resource turns Claude off in the channel. Deleting the resource is no substitute. A channel that has been removed inherits whether Claude is on, so Claude can reappear there.

**Edit 2: swap the resource block for a `removed` block.** Terraform gives up management, and the channel stays in Claude Tag:

```hcl
removed {
  from = anthropic_beta_claude_tag_slack_channel.support

  lifecycle {
    destroy = false
  }
}
```

`from` holds the resource address, and `destroy = false` sits inside the nested `lifecycle` block. Nothing changes until `terraform apply` runs. Any `anthropic_beta_claude_tag_bundle_target` resources of the channel need the same swap, because destroying one detaches its Claude Tag Bundle.

**Edit 3: delete the resource block.** Destroying the resource removes the channel from Claude Tag. Its settings, sessions, memory, and other Claude Tag data are deleted for good. The resource has deletion protection, so this edit works only as the second of two applies. The first apply sets `deletion_protection = false`, which belongs on the resource itself and not inside `settings`. That apply normally sets `enabled = false` too, since the API usually refuses a removal while Claude is on. With a restricted compliance configuration, removal works while Claude is on and `enabled` stays unchanged.

| Edit | Managed by Terraform afterward | Still in Claude Tag |
|---|---|---|
| `enabled = false` | Yes | Yes |
| `removed` with `destroy = false` | No | Yes |
| Resource destroyed | No | No, irreversibly |